**I administer Claude Code for our organization and set `enableArtifact` to `true` in managed settings. One developer still has no Artifact tool. How do I force it on?**

You can't override an off value. On Claude Code v2.1.242 or later, the switch for the Artifact tool is an exception to the usual rule that managed settings win. Claude Code respects `enableArtifact: false` from any scope, and likewise `disableArtifact: true` from any scope, even while a managed source has `enableArtifact` at `true`. No other setting turns the tool back on.

Check the places the developer's settings come from for either value: `~/.claude/settings.json`, the project's `.claude/settings.json`, `.claude/settings.local.json`, or a `--settings` flag.